**Exercise: predict the stored block after each update**

A Claude Managed Agents (beta) agent stores a `multiagent` block of type `multiagent_20261001`. Its `workflows` member is enabled, and `workflows.predefined_agents`, the list of existing agents that a workflow run may use, names a parser and a summarizer. Apply each `agents.update()` separately to that starting state.

**1. The update changes the system prompt and has no `multiagent` key.**
The whole block survives, including both listed agents.

**2. The update sends this block:**

```json
{"type": "multiagent_20261001", "workflows": {"type": "enabled"}}
```

Both types match the stored ones, so the server merges level by level. `predefined_agents` was omitted and keeps its stored value.

**3. The update is the same as 2, with a `predefined_agents` list that names only a translator.**
The translator is now the only listed agent. Lists aren't appended to: the one you send replaces the stored one. To end up with three agents, send all three.

**4. The update is the same as 2, with `predefined_agents` set to `null`.**
The key returns to its default. When the key set to `null` holds an object, every key inside it resets too.

**5. The `workflows` object is sent without a `type`.**
This breaks the rule that every object in the update carries its `type`.

**6. The update sends a block of the other `multiagent` type.**
Nothing is merged. A change of the block's type replaces the entire block.

A similar replacement happens one level down. A member sent with a `type` different from the stored one, such as `enabled` over `disabled`, is replaced whole, so its `inline_agents` and `predefined_agents` have to travel with it.